**I always write `-p 6274:6274` out of habit. Any reason to do it differently for the MCP Inspector container?**

Yes. For the MCP Inspector v2 Docker image, the bare form publishes on every host interface. That puts a backend that can spawn processes, along with the page that discloses its API token, on your whole local network. Add the loopback prefix so that only this machine can connect:

```
-p 127.0.0.1:6274:6274
```

Apply the same rule to every port you publish. Besides `6274`, that includes `6275` and `6278` if you publish the MCP Apps listeners, and each of those mappings should also begin with `127.0.0.1:`.